On a fresh server for an auto-parts store's fitment-lookup agent, every container starts but the link to the outside never comes up. The developer filled in the environment file by hand from an old note.

When an MCP tunnel on Claude Platform (research preview) won't connect, check the cloudflared logs first. The outbound connection to the tunnel edge is the first of three layers to diagnose, ahead of inner TLS and upstream routing, and cloudflared is the component on that hop.

A common cause is the `TUNNEL_TOKEN`, which can go wrong in three ways: it is missing, it has expired, or it was copied incorrectly. A hand-filled file based on an old note could have any of these faults, so the developer confirms that the value is present, current and exact. If it is, the other common cause is a firewall blocking outbound TCP/UDP on port 7844.